**How do I read the log of a past scheduled run?**

*One of my Claude Code cloud scheduled tasks misbehaved overnight. In a TypeScript Agent SDK session, how would Claude pull up that run's log with `RemoteTrigger`?*

It takes two actions of `RemoteTrigger`, the tool that manages cloud scheduled tasks. First, `list_runs` lists the task's recent runs, and it requires the `trigger_id` field. Then `get_run_log` reads the log of a single run, which is named by `session_id`. That value comes from the `list_runs` result.

```typescript
trigger_id?: string;
session_id?: string;
cursor?: string;
```

The `cursor` field pages through results and works with either action. Both `list_runs` and `get_run_log` require Claude Code v2.1.227 or later, and the tool needs a session authenticated with a claude.ai account on a plan with cloud scheduled tasks enabled.